**The `documents` array of `differentiation.json`**

The `documents` array in `differentiation.json`, the baseline file of Anthropic's k12-lesson-differentiation skill, has four entries. `teacher_plan` has audience `teacher`, while `worksheet_group_a`, `worksheet_group_b` and `worksheet_group_c` have audience `student`.

```
{"id": "teacher_plan", "audience": "teacher", …}
```

A document may also carry `"orientation": "landscape"` for a wide handout, and leaving it out means portrait. The Word renderer ignores this setting, but Design pages are laid out in landscape when it is present.